**What's wrong with leadership just picking which workflows to automate?**

Boris Cherny, creator of Claude Code at Anthropic, raised two risks during his Office Hours interview with DoorDash's Andy Fang. A leader who orders automation top-down might pick the wrong workflow, or might pick the wrong person to automate it. Cherny contrasted that with giving everyone the freedom to experiment. In that case, he argued, leaders get surprised as different people automate different things, some of which the leaders might not even have known were bottlenecks. He tied the point to how innovation actually happens.